Exactly four numbers describe the area that the browser `zoom` action of the Claude Messages API crops and enlarges. They are written as `[x0, y0, x1, y1]` in viewport pixels, and an array with fewer or more items does not fit the schema. These numbers go in the required `region` field. Choosing a tab is optional: leaving out the `tab_id` string makes the action default to the active tab, and null is also an allowed value. Both fields belong to `BrowserZoomInput`.

```json
{ "region": [500, 300, 640, 360] }
```